**What is the Carbone Skill I keep seeing in the Claude plugin marketplace?**

The Carbone Skill is the official templating reference for Carbone, a declarative templating language used to generate documents. It appears as a plugin in the Claude marketplace. Its listing says that the skill gives Claude complete knowledge of the language and sums up the scope as "tags, loops, conditions, formatters, aggregators, output formats". The claim of complete knowledge comes from the listing itself. In practical terms, the plugin supplies Claude with reference material on how Carbone templates are written.